**How many reviews a pull request to terraform-provider-anthropic needs**

At least one maintainer has to review a pull request before it is merged into anthropics/terraform-provider-anthropic. The contributing guide applies this to all pull requests and lists no exceptions. A contributor who has opened a pull request therefore waits on a maintainer's review before the change can go in. This requirement is the review process of the Anthropic Terraform provider.